**How to Use the Sidebar in Claude for Microsoft 365**

Claude for Microsoft 365, from Anthropic, places Claude inside Excel, PowerPoint, Word, and Outlook, where the user works with it through a sidebar. These steps cover ways to give Claude input and to reuse a process that works.

**Give an instruction.** Type in the sidebar, or use dictation to talk to Claude instead of typing. Either method is available, so choose whichever is faster.

**Add a document.** Drop a PDF or doc into any sidebar. Claude reads it alongside the file that is open and references it in the other apps.

**Bring in outside context.** Use connectors, which pull context from outside sources. They are accessed directly from the sidebar.

**Move between apps.** Continue the same conversation in the next application. Context carries from Outlook to Word to Excel to PowerPoint, and Anthropic says that after one thing is changed, every open file catches up.

**Save the process.** When a process is right, save it as a skill. A skill here is a saved workflow, and the team can use it the same way in all four apps: Excel, PowerPoint, Word, and Outlook.